When no fix is left to offer, or a later push delivers the fixes as suggested changes instead, Claude's pull request review crew in anthropics/claude-quickstarts (`pr-review-crew`) shuts its own stacked pull request and comments with the reason. While that pull request is open, commit your own work somewhere else, because each run of the crew rewrites the branch it comes from, `review-crew/pr-N`.